"A profile built from a forced fit is worse than a sparse profile built from what's actually true." That reasoning governs how Anthropic's product-legal plugin treats a maritime, military justice, tribal court, pro bono panel, academic consulting, amicus-only, public international law or international arbitration practice, or any other that the usual categories assume away. The user describes the work in their own words, Claude builds the profile from that account, and each template field is flagged as filled, adapted or left empty as inapplicable. The rule appears in the `cold-start-interview` skill in the anthropics/claude-for-legal repository.